An instruction to skip deliberation can work on one model version and have no stopping power on the next. Take the line "answer directly without deliberating." With effort set to `medium` or any level above it, Anthropic's testing found that Claude Fable 5.2 still thought before answering. The version that usually obeys that line is Claude Fable 5.1. On Claude Fable 5.2, the way to make easy requests quicker and cheaper is a lower effort level for those turns.